**Q: What goes in the root CLAUDE.md versus the nested ones for Claude Code, and should we commit them?**

A common layout has two levels. The root `CLAUDE.md` holds instructions that apply everywhere, such as coding standards and commit conventions:

```markdown
Prefix commit subjects with the package name, for example `api: add rate limiting`.
```

Each subdirectory's `CLAUDE.md` holds conventions specific to that area's stack. Here is a line from `packages/api/CLAUDE.md`:

```markdown
Write database queries with the Knex query builder. Never put raw SQL strings in route handlers.
```

A monorepo gets one such file per package. A large single tree gets one per subsystem, such as `src/db/` or `src/api/`. Commit them all so teammates inherit them. Each directory's owner typically maintains its file.